For a newsletter aimed at robotics hobbyists, a developer is writing up the model behind her new parts-identification tool, Claude Opus 5.6 (`claude-opus-5-6`). One paragraph discusses how the model's safety was evaluated, and her draft links it to the launch post because that was the page she had bookmarked.

A different document fits that paragraph. The system card holds the safety evaluations and deployment decisions for Claude Opus 5.6, and it is at https://www.anthropic.com/document/claude-opus-5-6-sonnet-5-6-system-card. The launch post is a separate announcement, at https://www.anthropic.com/claude-opus-5-6-and-sonnet-5-6.

Both live on anthropic.com, which makes them easy to mix up. She should cite the system card where the newsletter talks about safety evaluations or decisions about deployment, and keep the announcement link for the sentence that mentions the model's launch.